**What exactly do I type to get a weekly campaign report from Claude Tag?**

Paste a message like this one into the Slack channel where the team discusses campaign numbers:

```text
@Claude every Monday at 9am Eastern, post last week's campaign metrics as a chart: signups by campaign, week-over-week change, and a two-line note on anything unusual.
```

The message gives Claude Tag the day, the time with its timezone, the period to cover, the format and the contents. Keep "Eastern" or your own timezone in it, because schedules run in UTC. The digest also depends on a data warehouse connection in that channel, for example BigQuery or Snowflake, which runs the queries behind the chart.